**Natural and engineered partners of PD-L1 as known binders**

A screen for binders to human PD-L1 can be checked with proteins already known to bind it, and the receptor PD-1 offers two of them. One is the natural partner itself, the human PD-1 ectodomain. The other is an engineered, far tighter high-affinity variant of PD-1. The binder-gauntlet sample in anthropics/life-sciences puts both in its public reference panel as positive controls, cutting the first from the PD-1 chain of PDB 4ZQK and the second from the PD-1-variant chain of PDB 5IUS.